With a product launch two days away, the lone developer of a C# app for climbing gyms is tempted to update every package at once. Part of the app manages route-setting instruction folders for Claude, using response types written for the preview version of that API.

The folders are Agent Skills, and the Claude SDK is the package to hold back. Releases before C# SDK 12.44.0 are typed to the `skills-2025-10-02` beta shapes. From 12.44.0, `client.Beta.Skills` no longer sends that header and returns the same shapes as `client.Skills`. Code that depends on the beta types should stay on an earlier release until it is migrated.

Waiting is allowed, since migration is optional and requests that send the header keep working. Other SDKs have their own cutoffs: Go 1.68.0, Java 2.59.0, Python 1.2.0, TypeScript 0.122.0, PHP 0.45.0, and Ruby 1.67.0.